A disabled **Enable** button on the Claude Console's **HIPAA compliance** card means that an organization admin should contact Anthropic support or the account team. A missing card calls for a different response. If the company confirmed that the organization doesn't process protected health information (PHI), the Console hides the card and PHI workloads need a separate organization. If the card is missing for another reason, the admin contacts the Anthropic sales team, and Anthropic executes the Business Associate Agreement (BAA) and enables HIPAA readiness.